A freight broker's assistant seems to ask for carrier rates, road conditions, and dock times one by one, even though none depends on another. The developer checks his Python loop and sees that it posts every answer as a separate message.

That habit is a common reason Claude makes fewer parallel tool calls in the Messages API, meaning fewer responses that request several tools at once. With each `tool_result` block in its own user message, the conversation reads as if Claude had asked for one tool at a time. One user message holding all the results keeps Claude calling tools in parallel:

```python
messages.append({"role": "assistant", "content": resp.content})
messages.append({"role": "user", "content": results})
```

`results` lists every `tool_result` for the response `resp`. Claude Academy's parallel tool calling demo was recorded in September 2026 on Claude Sonnet 5 (`claude-sonnet-5`); results may differ on newer models.